**Reading versus writing: the cost shape of long-document summaries on the Claude API**

Output tokens carry the higher price, yet input dominates the bill when Claude condenses a long contract. Anthropic's estimate for 1,000 sublease agreements of 300,000 characters shows this. On Claude Opus 5.5, reading costs $432.00 and writing costs $124.00, for $556.00 USD overall, so input is about 78 percent of the total. On Claude Haiku 5.5, the split is $54.00 and $7.75, for $61.75 USD, with input near 87 percent.

The Haiku 5.5 total reflects the model's more expensive tier. Its prices change at a prompt length of 100,000 tokens:

| Prompt length | Input, per million tokens | Output, per million tokens |
| --- | --- | --- |
| 100,000 tokens or fewer | $0.10 USD | $0.50 USD |
| More than 100,000 tokens | $0.50 USD | $2.50 USD |

The second row holds the long-prompt prices. Both rates rise fivefold, so a long prompt makes the output dearer too.

A ninefold gap between the totals does not settle the choice of model. Legal summaries must be accurate, so the starting point is Claude Opus 5.6. A smaller model like Haiku 5.5 becomes a candidate when documents are big enough or plentiful enough that spending matters.

These totals are estimates, because the length of the output changes across documents and across repeated runs. A team gets a better figure from a small trial: summarize several of its own agreements, multiply the tokens in each response by the rates on the Pricing page, and extend the average cost to the full collection.